For a weekend demo, a farmers' market organizer needs the smallest loop that lets an agent query stall bookings on her laptop. This Python pattern for Claude Managed Agents (beta) answers each custom tool call by its `evaluated_permission` and exits only on an idle event that isn't `requires_action`. `call_tool` and `approved_by_user` are her own functions.

```python
def send(payload):
    client.beta.sessions.events.send(session.id, events=[payload])

with client.beta.sessions.events.stream(session.id) as stream:
    for event in stream:
        match event.type:
            case "agent.custom_tool_use":
                run = event.evaluated_permission == "allow"
                if event.evaluated_permission == "ask":
                    run = approved_by_user(event.name, event.input)
                    send({
                        "type": "user.tool_confirmation",
                        "tool_use_id": event.id,
                        "result": "allow" if run else "deny",
                    })
                if run:
                    send({
                        "type": "user.custom_tool_result",
                        "custom_tool_use_id": event.id,
                        "content": [
                            {"type": "text", "text": call_tool(event.name, event.input)}
                        ],
                    })
            case "session.status_idle" if event.stop_reason.type != "requires_action":
                break
```

The loop doesn't handle dropped streams, restarts, or confirmations for built-in or MCP tools. It also still runs a tool whose call closed during approval, such as after an interrupt or another client's denial. For production in Python, TypeScript, or Go, consider the SDK's tool runners, which reconnect for you.